**Glossary: How Claude Reaches Everyday Work Apps**

These terms come from Anthropic's guide "Claude for the financial industry."

**Claude Cowork.** This desktop application has Claude complete multi-step projects across local files and connected apps. It reads and writes local documents and calls services such as Google Drive, Gmail, Box and Asana. Anthropic says it suits projects like building a pitch book, reconciling a month-end close or preparing a board packet.

**Microsoft 365 add-ins.** The add-ins are one of two ways that teams can use Claude within Microsoft 365. They come from the Microsoft Marketplace and put Claude inside four apps: Outlook, Excel, PowerPoint and Word.

**Microsoft 365 connector.** The connector is the second way. It lets Claude search and analyze content held in Outlook, Teams, SharePoint and OneDrive, whether the user is in chat, in Cowork or in the add-ins.

**Context across the suite.** With Claude for Microsoft 365, context carries from app to app. An analyst can update a financial model built in Excel, get an explanation with cell-level citations, and turn the model into a slide or a client email with nothing rebuilt.

**MCP connector.** Such a connector gives Claude access to a specific data source over the Model Context Protocol (MCP). Among those Anthropic lists as relevant to financial services firms, the productivity and collaboration group consists of Asana, Box, Google Workspace, Microsoft 365, SharePoint and Slack. Diligence and data rooms are covered by Chronograph, Egnyte and SS&C Intralinks. Aiera and MT Newswires provide news and real-time feeds, while GLG, Guidepoint, IBISWorld and Third Bridge are listed for industry research and expert networks.